Which genes, pathways or proteins differ between a treated group and an untreated one? With counts or test results in hand, a scientist can attach them in Claude and put that question directly, naming the groups to compare. The procedure does not change when the data describes proteins instead of genes. Claude Science, once added to Claude, provides this comparison, and its gene expression viewer lets the results be explored beside the chat on a computer.